**Q: With the Revnu connector, does Claude do the marketing work itself? I assumed Revnu just gives Claude some extra marketing tools to work with.**

That assumption misses how the work is divided. The Revnu connector lets Claude hand go-to-market work to Revnu, which is itself an AI growth agent. According to its Claude marketplace listing, Revnu works like a growth hire or a marketing team for a business. Claude delegates the job, and Revnu carries it out and reports back in the conversation. Separately from that handoff, Claude can read the user's Revnu account, for example to browse leads, pipeline and results.